# Questions and answers: reading status fields in the TypeScript Agent SDK

**Why is `summary` missing from my subagent's `task_progress` messages?**
For subagent tasks, that field on `SDKTaskProgressMessage` holds a model-generated progress summary, and it is populated only with the `agentProgressSummaries` option enabled.

**Then why do my backgrounded MCP tool calls have a `summary` with the option off?**
Their `summary` comes from a different place. It is the latest progress reported by the MCP server, and it is independent of `agentProgressSummaries`.

**Where is the final number of thinking tokens?**
Read `usage.output_tokens_details.thinking_tokens` on the result message, not the estimates streamed in `thinking_tokens` messages. Two limits apply. The count exists when the model or provider reports a breakdown, and it covers the top-level agent loop without subagent tokens.

**How do `idle` and `requires_action` differ?**
Both are values of `state` on a `session_state_changed` message, which you receive by setting `CLAUDE_CODE_EMIT_SESSION_STATE_EVENTS=1`. With `idle`, Claude Code is waiting for your next prompt. With `requires_action`, the session is blocked until your host answers a request it sent, a permission prompt being one example. The third value, `running`, means the session is working.

**Can I assume the `result` message has arrived once I see `idle`?**
No. For a given turn, `idle` and `result` can come in either order, so code that needs the result should wait for the `result` message itself.

**Does `idle` wait for background work?**
That is adjustable. `CLAUDE_CODE_BG_TASKS_REPORT_RUNNING` changes whether `idle` waits for work such as a background subagent or a workflow run.